Claude Haiku 5.5 batch prices depend on prompt length, with the dividing line at 100,000 tokens. When it is used through the Message Batches API, which processes Claude Messages requests asynchronously, prompts up to 100,000 tokens cost $0.05 / MTok for input and $0.25 / MTok for output. Prompts over 100,000 tokens cost $0.25 / MTok for input and $1.25 / MTok for output, five times the lower tier. MTok means million tokens.